**`event.content` and `block.text` on `:"agent.message"` events (Ruby SDK)**

`event.content` on an `:"agent.message"` event is the list of blocks making up an agent's text reply in a Claude Managed Agents (beta) session, and each block exposes its words as `block.text`. A stream also delivers types your loop may not care about, so the `case` closes with an `else` branch that ignores them.

```ruby
stream.each do |event|
  case event.type
  in :"agent.message"
    event.content.each { |block| print block.text }
  else
    # ignore other event types
  end
end
```